The `shared/src/` directory of Canopy is laid out as follows in the build plan in Anthropic's archived `riv2025-long-horizon-coding-agent-demo` repository:

```
src/
├── schemas/
│   ├── common.ts
│   ├── project.ts
│   ├── issue.ts
│   ├── sprint.ts
│   ├── board.ts
│   ├── comment.ts
│   ├── search.ts
│   └── index.ts
├── types.ts
├── endpoints.ts
└── index.ts
```

The `index.ts` in `schemas/` re-exports all the Zod schemas. Types in `types.ts` come from `z.infer<>` and are never written manually, and `endpoints.ts` is a route map of method, path and request/response schemas. The plan tells the coding agent to write the exact schemas it supplies as the first coding step, Phase 1.